**Q: The API I need doesn't take a key in a header. Does that rule out network secrets in Claude Code cloud environments?**

Not necessarily. A network secret is a credential stored on an Anthropic-hosted cloud environment, and **Bearer**, the type for a key that travels in a request header, is only the default. When the API authenticates some other way, choose a different **Secret type** in the **Add secret** form.

The types listed are the same ones offered for connections in Claude Tag, the Slack integration for Team and Enterprise plans. One exception: people with the Admin or User role on Team or Enterprise get a shorter form, where the choices are **Token** or **Username and password**.